**Simpler MCP transports required a firm rule**

Transports for the Model Context Protocol (MCP) cannot be simplified while it stays unclear whether a server may start sampling, elicitation or roots requests with no client request behind them. That behavior had also never been an intended part of the protocol. On those two grounds, the authors of SEP-2260 (created 2026-02-16) declined to use **SHOULD NOT** language that discourages the pattern and still permits it, an alternative they named soft deprecation. Since SEP-2260 is Final and omits later changes, implementers take binding requirements from the current MCP specification.